`stop_reason="refusal"` on a `ResultMessage`, the final result message of the Python Agent SDK, means that the model declined to respond. It appears together with `subtype="success"` and `is_error=True`, so a refusal does not use one of the `error_*` subtypes. The refusal text is in the `result` field. If `result` is empty, read the text from the `AssistantMessage` that came before the result.